Porting a car-wash membership backend from Python to Go, a developer reaches the line that checks why a location owner's stored OAuth login failed to renew. The first guess at the Go method name does not compile.

That check is the validation call for MCP OAuth credentials in Claude Managed Agents vaults (beta), where a vault holds one end user's third-party credentials. Every SDK offers it on the vault credentials resource, but the spelling follows each language:

| SDK language | Method |
| --- | --- |
| Python, Rust | `mcp_oauth_validate` |
| TypeScript, Java, PHP | `mcpOAuthValidate` |
| C# | `McpOAuthValidate` |
| Go | `MCPOAuthValidate` |

In Go the full call is `client.Beta.Vaults.Credentials.MCPOAuthValidate(...)`, with MCP in capitals. C# is close but capitalizes only the first letter of that acronym: `client.Beta.Vaults.Credentials.McpOAuthValidate(...)`. The Python line being replaced was `client.beta.vaults.credentials.mcp_oauth_validate(...)`.